**Where a Claude Tag Bundle's instructions live, and what text they accept**

Instructions are one of three things that the Bundle object holds, alongside a name and a description. In the Claude Tag API, a beta for Claude Enterprise organizations only (header `experimental-claude-tag-2026-10-21`), that object is `beta_claude_tag_bundle` on `beta/organization/claude_tag/bundles`. The access that a Bundle grants isn't part of it, so reading the object doesn't tell you what the Bundle can reach.

Slack channels and workspaces have instructions too, and these are a separate thing. A Bundle's text doesn't surface in a channel's or workspace's settings, not even in a read of what applies in a channel. The accepted values also differ. A string of spaces clears a channel's or workspace's instructions, while Update Bundle rejects it for a Bundle.

Three conditions make Update Bundle answer `400`:

- **Size.** The text exceeds 10,000 bytes of UTF-8. Bytes are counted, so text with multi-byte characters reaches the limit in fewer than 10,000 characters.
- **Nothing visible.** The text isn't empty, yet no character in it is visible. White space alone is the typical case.
- **Hidden characters.** The text contains control characters, directional formatting characters, runs of invisible characters, or the like. Tabs, line feeds, and carriage returns aren't treated as hidden, so multi-line and indented text passes this check.

One exception covers the second and third conditions. When the submitted text is identical to the instructions already stored, the API doesn't run the visible-character and hidden-character checks. Any edit ends that exception, because the text then differs from what is stored.